A payroll services reseller keeps signing clients who leave within months. He asks only who his best clients are and sees no reason to study the ones who walked away.

The lead-finder skill in Anthropic's Small Business plugin treats those departures as half of the answer. Its Ideal Customer Profile, a description of customers derived from those who already pay, includes a counter-pattern: what the worst customers have in common, written under "Worst customers look like" when it is clear. The skill's guide holds that the counter-pattern matters as much as the pattern describing the best customers. It offers a sample finding, "Anyone under 10 employees churns inside a year" (churning means leaving), and says such a finding saves more money than any targeting criterion. The counter-pattern comes from the bottom 25% of customers ranked by value.